Marking a tool parameter as required and giving it a description can be done right on a struct field when a Go program uses the Claude API SDK's beta tool runner. The SDK builds the tool's schema, the description of the input that the tool accepts, from those annotations automatically. In the struct below, `city` is required and described as "The city name". The annotation that drives the generation is the `jsonschema` tag.

```go
type GetWeatherInput struct {
    City string `json:"city" jsonschema:"required,description=The city name"`
}
```